**Zero commits from active engineers**

A bank's developer-productivity dashboard ranks teams by code written with Claude Code. Many engineers show zero lines and zero commits, and pull request counts trail the repository's own history. The bank's Claude Enterprise organization already uses customer-managed encryption keys (CMEK).

That setup explains the numbers. For organizations using CMEK, Anthropic leaves some details of Claude Code and Cowork use out of its usage analytics to protect the organization's data. In Claude Enterprise Analytics API user activity, three fields in `claude_code_metrics.core_metrics` are affected:

- `lines_of_code` (lines added and removed) can be zero.
- `commit_count` can be zero.
- `pull_request_count` can be lower than the real number of pull requests.

An organization with CMEK should not use these fields to measure how much it uses Claude Code. The dashboard should drop the ranking built on them.